**Pausing a Claude Tag channel's scheduled posts**

A pause request to Claude Tag, Claude working in Slack, applies to the routines of the channel where you ask. Routines are scheduled work that posts to a channel, such as a Friday digest of open threads or a Monday sweep of unfinished follow-ups. An instruction like this one in your time-away message stops them from piling up unread while you're out:

```text
Pause this channel's scheduled posts until I say I'm back.
```